**I thought the audit scope read everything. Why not spend limits?**

*My understanding was that `read:org_audit` is a universal read scope for Claude Enterprise, so I planned to pull spend limits and usage reports with it.*

That plan won't work, because the scope is narrower than you assumed. On an Enterprise Admin API key, `read:org_audit` covers reads in five places: Admin API user management, the Compliance API, the Plugins API, the Connectors API (beta) and the IP allowlist (beta). The remaining APIs are outside it, and the Spend Limits API and the analytics APIs are two examples.

For your job, select the dedicated scopes. `read:spend_limits` reads each member's applicable spend limit and members' increase requests. `read:analytics` reads reports through the Claude Enterprise Analytics API and the Usage and Cost Analytics API.